A templating script at Wei's media company wraps every value in quotes, so the Claude Code policy he deployed contains this:

```json
{
  "disableAllHooks": "true"
}
```

Developers' hooks keep running, and a warning appears. Wei expected the restrictive reading, since on v2.1.282 or later Claude Code's managed keys with a single restrictive value fail closed, taking that value when unreadable, and quoted Booleans on the other Boolean keys read as Booleans.

`disableAllHooks` is an exception. In managed settings you deploy, an invalid value, even a quoted Boolean, is dropped with a warning, because enforcing `true` would unload the organization's managed hooks too. Wei removes the quotes from the template. An embedding host, meaning an application such as Claude Desktop or an IDE extension that launches Claude Code, is treated differently: its invalid value can still turn off user, project, and local hooks.